**A successful read is no proof of an hour-long entry**

Seeing cache reads on a resent prompt can suggest that its entries now last an hour, but Anthropic's tests of October 21, 2026 showed otherwise. Identical prompts resent at the longer setting hit entries written at 5 minutes all 31 times, yet a repeat after 8 minutes missed all 12 times. On the Claude Messages API, with Claude Sonnet 5.5, Claude Haiku 5.5, Claude Opus 5.5 and Claude Fable 5.1, a 1-hour prompt cache request that adds nothing did not extend 5-minute entries.